Hana, a civil engineering student, asked an AI for a five-year career plan and began following it step by step. A month later she noticed that she could not explain why she was chasing any of its goals.

The "AI in career planning" lesson in Claude Academy's AI Fluency for Students course draws the line that she crossed. AI excels at research, brainstorming and practice, but the student must drive the strategy. Career planning combines the AI's information gathering with the student's own self-knowledge and values.

In practice, Hana can ask Claude to research job market demand in the places where she wants to live, to brainstorm careers that use her skills in different ways, and to coach her through interview practice. Which roles to pursue, and which trade-offs to accept, such as stability versus growth, are choices that she makes herself.